Before he commits to a hosted agent service, a backend developer at a furniture retailer wants to know how the work is divided. Which parts would he write, and who handles the loop when a tool call fails halfway through a job?

With Claude Managed Agents, the developer defines three things: the agent's tasks, its tools and its guardrails. Anthropic then runs the agent on its own infrastructure. The loop he is asking about belongs to a built-in orchestration harness, the component that steers the agent as it works. That harness decides when to call tools, how to manage context and how to recover from errors. His part of the project is describing what the agent should do, what it can use and what limits it must respect.